Beth supports Windows laptops at a publishing house. Editors can't get the company's plugins, which live in a GitHub repository, and the error reads `CRYPT_E_NO_REVOCATION_CHECK (0x80092012)`. The proxy team can't change its certificates until next quarter.

The error means that git, cloning a plugin marketplace (the `marketplace.json` catalog's repository) for Claude Desktop on 3P, couldn't check whether a certificate has been revoked. Beth can work around it by running these commands on each device, in a terminal opened as an administrator:

```powershell
git config --system http.https://github.com/.sslBackend schannel
git config --system http.https://github.com/.schannelCheckRevoke best-effort
```

Then she clicks **Retry** in the banner on the **Plugins** page. Git now clones from that server instead of stopping at this error, and it still refuses a certificate that Windows finds revoked. Its connections to other servers don't change. A `"source": "git"` entry needs its own host's address in both commands.